**Sensitivity label blocking and search results**

Sensitivity label blocking in Claude, in beta for Enterprise plans, leaves items with a blocked Microsoft Purview label out of SharePoint, OneDrive, and whole-mailbox searches once Microsoft's search index holds the label. Before that point, a search through the Microsoft 365 connector can return a blocked file's name. For a blocked email it can return the subject, sender, recipients, and date. Labeled email in Sent Items and Drafts might still appear when Claude searches the whole mailbox.